On some plans and seat tiers, work done with a Claude Fable model in Claude Code does not count against the plan's included limits and is charged to usage credits instead. To see whether that is the case for your account, run `/model` with no argument and look at the Fable row in the picker. When usage credits pay for Fable, that row carries the text "Requires usage credits".